Name, degree and title, followed by institution name, address, phone number and email, are the details a protocol should give for both its Principal Investigator and its Medical Monitor. The side-by-side layout for these two contacts opens Key Roles and Study Governance, Section 10.1.5 of FDA-Clinical-Protocol-Template.md, the FDA/NIH template that comes with the clinical-trial-protocol skill in Anthropic's anthropics/healthcare repository.